Buyer List is a use of the Investment Banking plugin for Claude that builds a universe of buyers for a company, covering both strategic and financial buyers. Its example prompt in the plugin's marketplace listing is "Build a universe of strategic and financial buyers for a B2B SaaS company". Of the four uses that the listing shows, Buyer List comes last.